The maker of an invoicing tool wants newcomers who add its connector in Claude to see the tool's own site before they approve anything. Some of them arrive through a plugin, which is a bundle of connectors and tools, published by someone else.

With signing in with Claude (beta), Claude adds `idp_hint=claude` to its authorization request when the person picks **Continue with Claude**. The connector's authorization server then has two choices. It can redirect the person straight to Claude's approval page, or it can first show an optional Continue with Claude page.

The optional page suits the invoicing tool. It has one button, labeled with any of the allowed phrases for Claude sign-in. The page should name the product, because people might reach it from a plugin that the developer didn't publish.